The initial request is the first of the four steps in tool use, the feature that lets Claude obtain outside information. In this step the application sends Claude two things together: a question, and instructions on how to get extra data from external sources. The tool request, data retrieval, and final response steps follow it.